# Three console mistakes when connecting an authorization server to Claude Tag

An authorization server connection lets Claude obtain access tokens from an OAuth 2.0 server that you run. Admins set it up in **Authorization servers** on the **Federated agent access** page. Three plausible moves there don't do what they appear to.

**Finishing from the Gateways table.** After **Register server**, the audience address (the **Issuer URL** value, or the token endpoint if that field is empty) is listed as a gateway. It remains registered, and counts toward the gateway limit, even if the dialog is closed. Clicking **Add to bundle** on that row connects the address as a gateway, which makes the server impossible to connect. Instead, reopen **Connect an authorization server**, repeat the same **Token endpoint** and **Issuer URL**, and select the subject-check checkbox again.

**Letting a host wildcard cover the token endpoint.** An **Allowed API hosts** wildcard for the subdomains of `example.com` also covers `auth.example.com`. Covering the token endpoint's host is possible only when the endpoint sits in a folder of its own, as `https://auth.example.com/oauth2/token` sits in `/oauth2`. In that case, fill in **Allowed API paths** with the paths that Claude may use. A path overlapping the endpoint's folder, here `/oauth2`, isn't allowed.

**Writing paths as patterns.** Entering `/graphql/*` matches only a path with a literal `*` in it. Plain `/graphql` is the correct entry, and it already covers everything under it. The asterisk is just as literal in **Path prefixes**, the setting in the connection's **Edit connection** dialog that limits it to certain paths later. Those prefixes can't widen access either: if **Allowed API paths** were listed, a prefix can't allow a path outside them.